Inconsistent implementations that lost valuable error feedback were the result of two similar categories pointing to different reporting mechanisms in the Model Context Protocol (MCP). "Invalid input data" belonged with Tool Execution Errors, which reach the model, whereas "Invalid arguments" fell under Protocol Errors, which do not. That wording stood in the tool error-handling part of the 2025-06-18 MCP specification, and SEP-1303, dated 2025-08-05, identified it as the ambiguity to clear up.